**Decision Guide: Does the Benchling Connector for Claude Fit Your Team?**

The Benchling connector is a Claude marketplace integration for the Benchling research and development (R&D) platform. Four questions help a team decide whether to adopt it.

**Are your people the intended audience?** The connector is aimed at R&D leaders, informaticians and scientists. Its listing says that it offers these users "purpose-built research intelligence without leaving their workflow." A team made up of these roles matches the audience that the listing names.

**Is AI Chat turned on in Benchling?** This is the stated condition for use. A user whose Benchling account has AI Chat enabled meets it. A user whose account does not have it enabled needs that changed before the connector can be used in Claude.

**Do you know which tools it adds?** The connector comes with exactly three listed tools. They are named `benchling_agent`, `benchling_task_status` and `benchling_agent_edit_entry`. The marketplace page gives these names under the heading "Tools."

**How should you read the marketing language?** Two descriptions on the marketplace page are evaluative. One labels Benchling's scientific AI "best-in-class," and the other introduces Benchling as "the leading R&D platform built for AI-first science." Both come from Benchling's listing in the Claude marketplace, so a team weighing the connector should treat them as the listing's view of the platform.